Mei, a QA engineer, has only an hour before a release branch closes and knows she cannot write every missing test. Her question is which tests to add first. PR Test Analyzer, one of six agents in the PR Review Toolkit plugin on the Claude plugin marketplace, answers both halves of it: it identifies gaps in test coverage, and it ranks the missing tests by impact. To bring it in, Mei types a request such as:

```
Check if the tests cover all edge cases
```

A prompt like that triggers the test analyzer. Because PR Test Analyzer prioritizes the gaps by impact, Mei can spend her hour on the missing tests it places highest.